**Auditing three services without waiting three times**

*Chatty question:* So my Claude API agent audits our billing, auth and search services one after another, and it drags. They have nothing to do with each other. Is there a pattern for this?

*Answer:* Use concurrent subagents. A subagent is a separate request with its own context that handles one piece and hands back only its finding. Send the three audits at the same time, and the task waits for the slowest audit, not the sum of all three. This applies only to subtasks that are independent. It can add cost, because each subagent reads its own context, so judge it on the whole task's time, quality and cost.